# Glossary: terms for computer use on Claude Platform

**Computer use tool.** A Claude Platform tool for autonomous desktop interaction. Claude sees the screen through screenshots and operates it with mouse and keyboard control.

**Client toolset.** A group of tools that Anthropic defines and the developer's application executes. Computer use is one: the single entry `{"type": "computer_toolset_20260801"}` in a request's `tools` array enables it, and every call runs in an environment that the developer controls.

**Member tool.** One individual capability inside the toolset. `computer_toolset_20260801` has 17 of them, including `screenshot`, `left_click`, `type` and `zoom`. When Claude calls a member, the `tool_use` block holds the member in its `name` field and carries `"toolset_name": "computer"`.

**Batch action.** Several member calls that arrive in one turn, for example a `left_click` followed by a `screenshot`. Claude often responds this way when it uses the toolset.

**Earlier tool versions.** The versions `computer_20251124` and `computer_20250124`. An integration built on either one can be migrated to `computer_toolset_20260801`. The beta headers listed for computer use are `computer-use-2025-11-24` and `computer-use-2025-01-24`; a request that declares the toolset needs no beta header.

**Prompt injection.** Commands placed in content, such as webpage text or an image, that Claude in some circumstances follows even though they conflict with the developer's instructions. The risk is stated for computer use in general, with no supported model (Claude Opus 5.6, for instance) named as an exception. The countermeasure is to isolate Claude from sensitive data and actions.

**Prompt injection classifiers.** An automatic layer that scans what the computer use tool returns, screenshots included. When it flags a potential injection, it steers the model to check that the instruction really came from the developer before acting. Isolation, domain allowlists and human confirmation stay important alongside it.